**We sketched a collapsible "show reasoning" panel for our Claude Managed Agents app. Can `agent.thinking` previews fill it?**

They can't supply the text. When you pass `agent.thinking` in the `event_deltas[]` query parameter (event deltas are in beta), the stream announces that a thinking block has started, and that is all the preview contains:

```json
{
  "type": "event_start",
  "event": {
    "type": "agent.thinking",
    "id": "sevt_01abc..."
  }
}
```

No `event_delta` events follow this start, unlike an `agent.message` preview, which does receive text fragments. The buffered `agent.thinking` event that concludes the preview won't fill the panel either, because it is a progress signal with no thinking content. What these events support is a status display: turn it on at `event_start` and off when the preview concludes.